**Asking for less on one refresh and everything on the next**

Suppose a person approved `openid`, `email`, `profile`, and `offline_access` through the beta sign-in with Claude feature. The app may request a subset on a refresh, but nothing outside what the person approved. To return to the full approved set, minus anything no longer on for the app, a later refresh drops the parameter altogether. The token response reports what was granted in a field with the same name as that parameter, `scope`.